A curator at a natural history museum built a labeling plugin under her own account and asks IT to switch it on for the exhibits team. The developer who maintains the museum's admin scripts tries the call used for company plugins and receives `404`.

The cause is ownership. In the Plugins API, installation settings decide who can use an organization-owned plugin, either across the whole organization or for one group. A member-owned plugin, such as the curator's, has shares instead, so the `/v1/organizations/plugins/{plugin_id}/installation_settings` endpoints return `404` for it.

The script can read who she has shared it with through `GET /v1/organizations/plugins/{plugin_id}/shares`, but shares are read-only in this API. The Plugins API needs an Enterprise Admin API key and serves Claude Enterprise organizations only, excluding Claude Console organizations and those with HIPAA readiness enabled.